Subtitle translators at a film distributor keep their style sheets and ready-made instructions on a shared server. A developer already lets Claude call that server's timing-check tool by URL. Now she wants to pull in the style sheets and instructions too, and her request has no place for them.

The server speaks Model Context Protocol (MCP), in which the instructions are prompts and the style sheets are resources. The `mcp_servers` API parameter of the beta MCP connector suits remote servers when only tools are needed. An application that needs MCP prompts, MCP resources, or more control over the connection with the base SDK should use the Anthropic SDK's client-side MCP helpers. In Python, with an `AsyncAnthropic()` client and a connected `mcp_client`:

```python
from anthropic.lib.tools.mcp import mcp_message

prompt = await mcp_client.get_prompt(name="my-prompt")
response = await client.beta.messages.create(
    model="claude-opus-5-6",
    max_tokens=1024,
    messages=[mcp_message(message) for message in prompt.messages],
)
```

Resources go through `mcp_resource_to_content` or `mcp_resource_to_file` from the same module.